**Q: Which prompting techniques are in Claude Academy's Google Cloud course, and how long is the quiz on them?**

The "Prompt engineering techniques" module of "Claude on Google Cloud" teaches four techniques after an opening lesson titled "Prompt engineering". They are being clear and direct, being specific, structuring prompts with XML tags (the lesson is called "Structure with XML tags"), and providing examples. The module closes with the "Quiz on prompt engineering techniques", which is Quiz 3 of 9 in the course and is listed at 5 minutes. That quiz sits between the lesson "Providing examples" and the lesson "Introducing tool use", which opens the next module.